**Token amount formatting in tres-asset-balance-validation?**

The skill, from the TRES Finance plugin for Claude Code, caps token amounts at 3 decimal places. Amounts of 1,000 or more get comma separators, as in `846,492.356`. Amounts below 1,000 get 3 decimals, as in `0.386`. Anything smaller than 0.000001 switches to scientific notation, such as `3.54e-07`, and a null or missing amount shows an em dash (`—`). The skill supplies this function:

```javascript
function formatAmount(n) {
  if (n === null || n === undefined) return '\u2014';
  if (Math.abs(n) < 0.000001) return n.toExponential(2);
  if (Math.abs(n) >= 1000) return n.toLocaleString('en-US', {minimumFractionDigits: 2, maximumFractionDigits: 3});
  return n.toFixed(3);
}
```